**How do I stop Claude's visuals from covering basics I already know?**

*I'm not a beginner. How do I get a diagram about the hard part only?*

Say in one line what you already understand. Claude uses that line to decide what to skip, so more of the inline visual (the diagram or animation that it builds inside its chat answer) goes to the part that is unclear to you. Take a student of orbital mechanics who writes that they know a planet speeds up near the sun but not why. The fact that the planet speeds up is already settled for that student, so the "why" is what Claude animates.